# Worked example: reading the response from Archive Federation Issuer

An administrator archives a federation issuer through the Claude API's beta Archive Federation Issuer endpoint, passing `fdis_01SDCCSbTxrXDpWc1phhtcfK` as `federation_issuer_id`. That string is the endpoint's single path parameter and names the issuer to archive. A 200 response has this shape, shown with placeholder values:

```json
{
  "id": "fdis_01SDCCSbTxrXDpWc1phhtcfK",
  "archived_at": "2019-12-27T18:11:19.117Z",
  "archived_by_actor_id": "archived_by_actor_id",
  "check_jti": true,
  "created_at": "2024-10-30T23:58:27.427722Z",
  "created_by_actor_id": "created_by_actor_id",
  "issuer_url": "https://token.actions.githubusercontent.com",
  "jwks": {
    "type": "discovery",
    "ca_cert_pem": "ca_cert_pem",
    "discovery_base": "discovery_base"
  },
  "jwks_polling_disabled_at": "2019-12-27T18:11:19.117Z",
  "max_jwt_lifetime_seconds": 0,
  "name": "github-actions",
  "poll_status": {
    "consecutive_failures": 0,
    "last_fetched_at": "2019-12-27T18:11:19.117Z",
    "next_poll_at": "2019-12-27T18:11:19.117Z"
  },
  "type": "federation_issuer",
  "updated_at": "2024-10-30T23:58:27.427722Z",
  "updated_by_actor_id": "updated_by_actor_id"
}
```

The body is a `BetaFederationIssuer` object, marked by the `type` value `"federation_issuer"`. Such an object describes an external OIDC identity provider that the organization has registered and trusts for the jwt-bearer grant of RFC 7523.

Start with identity. The `id` repeats the ID from the path, and the `name` is `github-actions`. The `issuer_url` is `https://token.actions.githubusercontent.com`; this value must equal the `iss` claim of a JSON Web Token (JWT) exactly.

Next come three pairs of a timestamp and an actor ID: `created_at` with `created_by_actor_id`, `updated_at` with `updated_by_actor_id`, and `archived_at` with `archived_by_actor_id`. The top level also carries `check_jti`, `max_jwt_lifetime_seconds` and `jwks_polling_disabled_at`.

Two members are nested objects. In this example `jwks` has the `type` `"discovery"` together with `ca_cert_pem` and `discovery_base`. The other, `poll_status`, contains `consecutive_failures`, `last_fetched_at` and `next_poll_at`.